**Worked example: finishing a three-Skill run and totaling its tokens**

The Claude Cookbook notebook "Claude Skills for financial applications" (October 15, 2025; Python, Anthropic SDK 2.0.0 or later) runs three Anthropic Skills one after another. `xlsx` produces the analysis with calculations and charts, `pptx` produces the summary of insights, and `pdf` produces a formal report on the process. The whole sequence is expected to finish in 2-3 minutes.

A counter is created before the first step, and every step adds to it. The last step is shown here with a shortened prompt. The prompt supplies the report's wording under capitalized headings and ends by saying how to format it.

```python
pipeline_tokens = {"input": 0, "output": 0}
# ... xlsx step and pptx step, each adding its usage ...

pdf_pipeline_prompt = """
Create a PDF document summarizing the quarterly reporting pipeline:
EXECUTIVE SUMMARY
This document summarizes the Q4 2024 business metrics generated through
our automated reporting pipeline.
KEY METRICS
- Revenue: $3.2M (15% QoQ growth)
NEXT STEPS
- Add automated email distribution
Format as a professional technical document.
"""

pdf_response, pdf_results = create_skills_message(
    client,
    pdf_pipeline_prompt,
    [{"type": "anthropic", "skill_id": "pdf", "version": "latest"}],
    prefix="pipeline_3_documentation_",
    show_token_usage=False,
)
pipeline_tokens["input"] += pdf_response.usage.input_tokens
pipeline_tokens["output"] += pdf_response.usage.output_tokens
```

`create_skills_message` is the notebook's helper, and all three pipeline calls pass it `show_token_usage=False`.

Take some made-up usage numbers. If the three responses reported 1,000, 800 and 600 input tokens and 3,000, 2,000 and 1,600 output tokens, `pipeline_tokens` would end as `{"input": 2400, "output": 6600}`. The total is 9,000 tokens, or 3,000 per document.